**A Managed Agents tool was blocked, yet the session carried on**

Sometimes a Claude Managed Agents session continues working after a tool call never executed, and the client was not asked to approve anything. The agent saw an error tool result, flagged `is_error: true`, reading `Permission to use {tool_name} has been denied.` The server evaluated the call as high-risk and stopped it, a decision the client cannot reverse. These signs point to the "denied" outcome of the `auto` permission policy, under which the server evaluates each call.